A cookie check is one way to keep the Claude sign-in button hidden from everyone except testers, which matters because the button would fail for other visitors to your login page. Your login page must then identify the tester's browser, and the tester's email address must appear under **Test users**. All of this belongs before the deployment of sign-up from your connector (signing in with Claude beta) whenever the OAuth app's **Settings** tab in the Claude Console shows **Who can link** as **Test users only**.